**I'm new to Claude Enterprise plugins. If I declare `mcpServers` and `hooks` in my root `SKILL.md`, do they end up in the manifest?**

`mcpServers` does, and `hooks` does not. When you upload through the Plugins API, a top-level `SKILL.md` adds to the manifest if its frontmatter declares plugin components under a manifest key, such as `commands` or `mcpServers`. The server merges those keys into the manifest, together with the frontmatter's `description`, `version`, and `license`. Hooks are the exception: they stay with the skill.

The manifest file, `.claude-plugin/plugin.json`, takes precedence. Wherever both files set a value, `plugin.json` wins. For example, if each file gives a `version`, the manifest keeps the one from `plugin.json`.